**We're sketching our roadmap and I'm curious what other organizations said they'd do with agents in 2026. Does Anthropic's report have numbers on that?**

It does. In the survey that Anthropic ran with the research firm Material in late 2025 for The 2026 State of AI Agents Report, 81% of organizations planned to tackle more complex AI agent use cases in 2026. The report gave two figures for the form that this would take: 39% developing agents for multi-step processes, and 29% deploying them for cross-functional projects. These numbers record what respondents said about their 2026 plans when asked in late 2025, so they are intentions and not measured outcomes.